Whether Claude addresses a colleague's pull request comment depends on that person's standing on the code host. GitLab commenters need at least the Developer role. Bitbucket counts default reviewers, plus anyone who can push on Data Center. Azure DevOps counts required reviewers whom a branch policy names individually. GitHub counts people with write access and, on github.com, Claude's bot. Teammates' comments can be skipped on Azure DevOps and bitbucket.org, though a private repository lets you allow them. These rules, along with handling your own comments, govern a watch, Claude's continuing work after `/ship` or `/steward` in Claude Code.